An associate at a small advisory shop has a team style guide and an old workbook her director likes, and she has also just asked for larger fonts in a peer comparison. She wonders which of these Claude is told to follow. The comps-analysis skill in Anthropic's anthropics/financial-services repository, which teaches Claude to build comparable company analysis spreadsheets, settles such conflicts with a ranking:

1. The user's explicit formatting preferences
2. Formatting from any uploaded template files
3. Company or team style guides
4. The skill's own defaults

Under this order her request for larger fonts comes first, the workbook comes next if she uploads it as a template, and the style guide follows. The skill labels its own visual conventions optional, calls them "suggested defaults only," and applies them only when no other guidance has been provided.